**Where users return, and what workspace a new OAuth app is scoped to**

Two questions about a newly created OAuth app can be answered from its `platform_oauth_app_created` record in the Claude Compliance API (`GET /v1/compliance/activities`). If the app is scoped to a workspace, that workspace's tagged ID is in `workspace_id`; an app without such a scope has the field null or missing. The addresses that users may be returned to once they have authorized the app are listed in `redirect_uris`, an array that holds nothing when the app uses Apple App Attest.